**Q: Redeemed the token, the retry was cheaper, great. But the original refused call and its server tool usage weren't reversed. Did I miss a step?**

You missed nothing. Fallback credit, in beta on Claude Platform with the header value `fallback-credit-2026-07-01`, touches only the retry: it bills the tokens that the refused request read from cache at the fallback model's read price instead of its write price. It does not reimburse the refusal, and it does not reimburse server tools that ran ahead of the refusal.

Whether a given refusal is billed in the first place is a separate matter with its own rules. Anthropic's Refusals and fallback pricing page lists which refusals are charged.